Users setting up Anthropic's Product Counsel plugin don't have to type out a description of their company. A link to the latest 10-K, a Wikipedia article, an "about" page or the company website is enough for Claude to extract from. Alternatively, a single sentence will do if it says what is sold, who buys it, and whether the route is direct sales, channel, marketplace or subscription. Both options are offered in Part 1 of the product-legal `cold-start-interview` skill in the anthropics/claude-for-legal repository.